**When a chat opens where a task was expected**

If a home screen message in Claude Desktop on third-party platforms (3P) opens a chat rather than a task with its extra tools, check the app version and the device. A Windows machine with the legacy `.exe` install gets chats when the app is older than 20.10192.0. A device on which the app finds that Claude's virtual machine can't run gets chats when the app is older than 20.3155.0. Both cases are how earlier versions handle Unified Claude, the single **Claude** tab for chats and tasks.